# Code review: a comment that misreads a dateless Claude model ID

A pull request for a service that calls the Claude API contains this configuration:

```text
# All three track the newest release automatically
summary_model = claude-sonnet-4-6
triage_model  = claude-haiku-4-5
report_model  = claude-opus-5
```

**On `summary_model`.** The comment is wrong for this line. `claude-sonnet-4-6` belongs to the Claude 4.6 generation, where the ID without a date is the canonical ID of the release and maps to one fixed snapshot. It does not route to the latest or best-performing version. Anthropic leaves the weights and configuration of an existing model ID unchanged, and an updated version arrives under a new ID. To adopt that version, someone has to edit this line.

**On `triage_model`.** This value has the same shape as the first but is a different kind of name. `claude-haiku-4-5` is an alias, one of the shorter names that the Claude API offers for the Claude 4.5 models. It resolves to the most recent dated snapshot of that minor version, which is narrower than "the newest release". The pinned-version guarantee, under which the model stays constant for the life of an ID, does not extend to aliases. If the team wants that guarantee, use the dated ID `claude-haiku-4-5-20251001`.

**On `report_model`.** The value is well formed. Claude Opus 5 is a major-version release, and such releases omit the minor segment, as `claude-sonnet-5` does too. Like the first line, it names a fixed snapshot.

**Requested change:**

```text
# Pinned model IDs; edit these to move to a new version
summary_model = claude-sonnet-4-6
triage_model  = claude-haiku-4-5-20251001
report_model  = claude-opus-5
```